**Q: I'm writing a parser for organization setting changes from the Claude Compliance API. What shape do the individual changes have?**

A `ClaudeOrganizationSettingsUpdated` activity returned by `GET /v1/compliance/activities` holds its changes in an `updates` array, where each entry describes a setting change. Entries for project and chat sharing, email updates, Claude Security permissions, Artifact types, browser data import and Claude Science auto mode share three fields: an optional `type` string naming the setting, plus `current_value` and `previous_value`, each an optional boolean or null.

```json
{
  "type": "claude_ai_chat_org_sharing_enabled",
  "current_value": false,
  "previous_value": true
}
```

Have your parser accept `true`, `false`, null or a missing field for both values. Don't apply the boolean shape to every entry, because some other settings, such as the Claude Science featured connector lists, carry arrays of strings.